**Troubleshooting misrouted tickets in a Claude classifier**

This entry covers a support ticket router that calls a model such as `claude-haiku-5-5` through the Claude API and asks it for each ticket's intent, the request behind the message. Certain kinds of ticket might be misclassified. The general remedy is to put explicit instructions or examples in the prompt showing how to treat each edge case, including cases peculiar to your own business.

**Symptom: indirect requests get the wrong label.** Customers often state needs obliquely. "I've been waiting for my package for over two weeks now" contains no question, yet it might be a request for order status.
*Fix:* Supply real customer examples of such messages, each paired with its underlying intent. Where intents are especially nuanced, also spell out what distinguishes each one, so the same distinction carries over to other tickets.

**Symptom: unhappy tickets are labeled by mood.** When a customer voices dissatisfaction, the classifier might favor the emotion over the underlying problem.
*Fix:* Say when sentiment should take priority and when it should not. One possible instruction:

```text
Ignore all customer emotions. Focus only on analyzing the intent of the customer's request and what information the customer might be asking for.
```

**Symptom: a ticket with several issues is routed on a minor one.** If one interaction raises multiple problems, picking out the primary concern might prove difficult.
*Fix:* Make the priority order of your intents clear, so that the extracted intents can be ranked and the main concern identified.